# Designing alerts for Linked billing refresh errors

Monitoring for a Linked billing integration (Claude Platform OAuth, prerelease beta) should group failed token refreshes at `auth.claude.com` by error and by how many customers are affected. These alerts cover the cases that need a person.

**`invalid_client`.** The app's client assertion, the JWT that authenticates it, failed. Nothing was revoked. Correct the assertion and resend.

**`invalid_scope`.** Either the request included a `scope` parameter or `billing:attribution` is no longer on the app. This error and other `4xx` errors such as `invalid_request` leave the tokens intact, so resend after the fix.

**`unauthorized_client`.** Put `error_description` in the alert, because it usually names the cause, such as a missing default workspace or the loss of `offline_access` from the app. Check whether anyone changed or archived the operator service account. If so, every working token gets this error and repeated sends can't help.

**`invalid_grant` for one customer.** Stop that customer's refreshes. The response gives no reason, so ask Anthropic support or your account team whether the organization is suspended. A suspended customer shouldn't be unlinked, and their refresh token should be kept for when the suspension ends.

**`invalid_grant` for all customers at once.** Look on your side before linking anyone again, for example for an archived workspace.

**A customer stopped after a lost network connection, `5xx` or timeout.** The server might have a fault that could cost more connections. The responder should:

1. Pause refreshes for the other customers.
2. Refresh a single customer.
3. Resume the rest only when new tokens come back. After `invalid_grant`, try a different customer. After any other result, keep the pause in place and handle that result by its own rule.